**We use a fallback for refused Claude requests. Once the turn finishes with `end_turn`, is any leftover tool call fine to execute?**

No. A `refusal` from the Claude API can cut a `tool_use` block off partway through its input, which is why a refused turn's tools must never run. After a fallback, the message can end with `end_turn` and still hold the call made by the model that refused. In a streaming TypeScript tool runner (`client.beta.messages.toolRunner`, beta), both cases call for leaving the outer loop before the tools execute:

```typescript
const message = await messageStream.finalMessage();
const hasToolUse = message.content.some((b) => b.type === "tool_use");
if (message.stop_reason === "refusal") break;
if (hasToolUse && message.stop_reason === "end_turn") break;
```

The second check requires both conditions; it targets `end_turn` only when a `tool_use` block is present.